**`notify_when_idle`**

`notify_when_idle` is an input of Claude Code's `SendMessage` tool. Claude uses it to subscribe to one notice from another of your sessions on this machine, sent when that session next goes idle (finishes a turn with nothing queued) or exits. Claude can attach it to a message it is already sending or use it alone. You never call the tool yourself. A plain prompt is enough:

```text
Tell me when the migration session finishes what it's working on
```

Claude Code v2.1.236 or later is required in both sessions.